To learn which person a Claude Academy course record belongs to, a Claude Enterprise integration reads the user ID or email address from the `actor` object of the Admin API enrollment:

```json
"actor": {
  "type": "user_actor",
  "user_id": "user_01J3K4L5M6N7P8",
  "email_address": "sam@example.com"
}
```

New kinds of actor may be introduced by Anthropic, so code shouldn't assume this shape for every enrollment. Read `user_id` or `email_address` only after confirming that `actor.type` equals `user_actor`.